A cosmetics shop's operations manager notices that the average order has fallen and asks why. The merchant agent's `performance-insights` skill, in Anthropic's anthropics/commerce-agents repository, sets an order for answering. The agent first says what moved, by how much and against which baseline. It then confirms the movement before explaining it: when a partial period, a gap in the series or an unusual baseline is the explanation, it says so and stops. If the movement holds, the agent locates it by querying by segment, meaning one part of the operation, and names the segment that accounts for most of the movement, with its share. Because the manager asked about an average, one more step applies. The agent says whether the falling average is a lower level or a cheaper mix, when the series show which.